**Will AI eventually take over from RAINN's hotline staff?**

RAINN's CTO rules that out. William Bondurant of RAINN (the Rape, Abuse & Incest National Network) told Anthropic, "We are not going to replace our victim services staff with AI." He said the organization will instead use AI to automate and to get a person to a human being "quicker, faster, and better." He explained that the hotline has been around for 32 years, and what has made it work is that someone who finds the courage to call reaches a trained person who knows what they are doing. He defined the job of the tools this way: "The role of the technology is to clear the path between the survivor and that human being."